`user.custom_tool_result` is the event through which a Claude Managed Agents (beta) client returns the output of a custom tool. In a multiagent session it also answers custom tool calls made by subagents, which reach the client cross-posted on the primary thread. The event is keyed by `custom_tool_use_id`, and the server uses that ID to deliver the result to the subagent's thread, so the client sends no `session_thread_id`. With the Python SDK it goes out through `client.beta.sessions.events.send`, the same method that sends a `user.tool_confirmation`.